**A cost advantage that came from scheduling**

Before accepting that one variant of a Claude application is cheaper and quicker, ask whether it simply ran against an already warm prompt cache while its rival started cold. In that case the gap partly reflects the order of the runs, not the variants themselves. One number reveals the problem: how much of each variant's tokens were cache reads. A material difference in this cache-read share is a warning that the comparison is not like for like.